**Q: Our MCP server exposes skills under `github://` addresses. I thought the skills listing only covered `skill://` URIs, so do we need a separate way to enumerate ours?**

You don't. In SEP-2640, the MCP Skills Extension proposal created on 2026-04-23, the `skills/list` method serves entries for a server's skills whatever URI scheme they use. Enumeration is uniform across schemes.

Servers SHOULD use `skill://`, but they MAY use another scheme native to their domain. A skill at `github://owner/repo/skills/refunds/SKILL.md` is listed through the same method as `skill://git-workflow/SKILL.md`. The structural rules still apply under any scheme: the skill path ends in the skill's name, and `SKILL.md` is explicit in the URI. SEP-2640 is preserved as a Final, historical record, and the current MCP specification carries the authoritative requirements.